# Counting pitfalls in the compliance activity feed

Counting records from the Compliance API endpoint `GET /v1/compliance/activities` does not always give the number of changes or items involved. Four activity types show why.

**One record, many files.** `claude_file_exported` is written when a file is exported from Claude to an external storage destination, or when a person uses a Claude app to download a file from a chat's sandbox, whether the chat is theirs or was shared with them. Several files downloaded at once form a single activity. Downloads by file ID are not in this count at all, since they are recorded as `claude_file_viewed`.

**Two records, one action.** An organization can add domain names that it intends to prove it controls, separately from its email domains. The types are `claude_directory_domain_added`, `claude_directory_domain_checked` and `claude_directory_domain_removed`. If a name was not proven in the time allowed and the organization adds it again, the name is removed and added anew. A removal record followed just after by an added record for the same name can therefore be a re-add.

**A record with no change.** `claude_insights_attribution_setting_updated` tracks an organization admin setting whether Smart Reports, which are aggregate usage analyses, may be opened in the rendering that attributes findings to individual, identified members. With the setting off, no member can open that rendering. Every write is recorded, so the event's two values are equal when the existing value was written again.

**One type, opposite directions.** `claude_enterprise_upgrade_credit_updated` covers an organization admin either cancelling or turning back on the monthly usage credit for upgrading from the Team plan to the Enterprise plan, along with its recurring monthly charge. Its count is not a count of cancellations.